`Anthropic::VertexClient` is the Anthropic Ruby SDK's client class for the platform named Claude Models on Google Cloud (Google managed). It requires the `googleauth` gem, so an application that uses this class needs that gem installed. The class serves the Google managed offering, and the Anthropic managed offering on Google Cloud has a different client class.